Suppose you serve end customers with user profiles on Claude Models on Google Cloud (Anthropic managed) and want to offer them zero data retention, abbreviated ZDR. The step to take is accepting a set of terms, and the place to do it is the Verification Portal. Look there for the **Platform Zero Data Retention terms**. Claude Platform on AWS handles ZDR for end customers through the same terms in the Verification Portal.